# Improving cache sharing across machines with the Agent SDK

A team running many automated Agent SDK processes across several users and machines may want better use of the prompt cache among them. Any difference in the system prompt changes the prefix, the opening content that the API must match exactly, and everything after the difference is recomputed. One source of such differences can be taken out: callers operating fleets like this can relocate the auto memory location so that it no longer appears in the system prompt.